A risk rating, a list of every rule outcome with the rule cited, and flags on anything missing or worthy of escalation: these are what the KYC Screener plugin for Claude produces when a firm's know-your-customer and anti-money-laundering (KYC/AML) rules grid is applied to a parsed onboarding record. That step is intended to follow `kyc-doc-parse`, the skill that does the parsing. The skill that applies the grid is `kyc-rules`.